Ingrid, a support lead, has made several static summary pages with Claude Code without seeing any confirmation. Today she asks for a board that fetches fresh ticket data whenever someone opens it and lets viewers download a file, and Claude Code stops to ask permission.

The difference lies in what this Claude Code artifact declares. An artifact is a live web page published from a session to a private URL on claude.ai, and a publish can declare runtime capabilities for the page, such as connector calls or file downloads. Outside `bypassPermissions` mode, Claude Code asks before a publish that declares such capabilities. In auto mode, the classifier reviews it in place of the prompt. Ingrid's board needs both connector calls and downloads, so the prompt is expected, and she approves it to let that publish go ahead.